Tomasz has been handed an old inventory system and told to bring it up to date. He doesn't know which step comes first, and he would prefer not to copy a large codebase into a new folder just to begin.

Version 1.0.0 of the code-modernization plugin for Claude Code added a front-door command for this moment:

```
/code-modernization:modernize
```

The command asks once what Tomasz wants done and records the answer in `analysis/<system>/INTENT.md`. It then shows the road ahead and gives him the exact first command to run. Later commands read what he said, so he is not asked twice. For the copying worry, the option `--source <path>` links the code, so nothing has to be copied.